A bare note such as "Use the staging database" appended after tool results risks being ignored by Claude Opus 5.6, and the same holds for other decisions and handoff notes. The fix is a first line that introduces the text and signals where it came from. Application text starts with "This app received the following while you were working." Words typed by the end user start with "The user sent the following message while you were working." Either line opens the `content` of the mid-conversation system message, the `role: "system"` entry in the Claude Messages API `messages` array.